Some of Amara's overnight Managed Agents sessions go quiet, and her Java monitor guesses from the last text whether the model declined the task or the code repository caused trouble. The guesses are often wrong.

Version 2.67.0 of the Anthropic Java SDK, released on 2026-09-30, gave her fields to check. It added a refusal stop reason and `stop_details` to Managed Agents session idle events, and it added repository error types to Managed Agents session errors. Her monitor can read the stop reason on the idle event and the type on a session error.

Amara also uses the MCP (Model Context Protocol) tunnels beta, which changed in 2.67.0 too. Tunnel gained a read-only `transport` object, and the create response began returning the one-time relay `token`, so her code should capture that value from the create response.